**Questions hook authors ask about Claude Code 2.1.329**

Version 2.1.329 of Claude Code touched hooks in three places: the warnings shown about them, their effect in Code Mode (where a script makes tool calls), and the data that Stop hooks receive.

*Does an erroring PreToolUse hook still refuse a tool call made by a Code Mode script?*

No. Since 2.1.329 an error in a PreToolUse hook no longer refuses the script's call, which is how such hooks behave outside Code Mode.

*What if the hook has to refuse?*

A command, HTTP or MCP tool hook that must refuse needs this setting:

```json
"onFailure": "block"
```

*Will anyone notice when hooks in managed settings fail to load?*

In Claude Desktop and other non-interactive hosts, 2.1.329 added a warning in the conversation for that failure.

*Can a user tell where a folder's hooks come from?*

The trust dialog gained a warning in this release that states where the folder's hooks are declared.

*Why does a Stop hook see `monitor` where it used to see `shell`?*

For Stop and SubagentStop hooks alike, 2.1.329 changed the entry for a Monitor's script in `background_tasks` from `shell` to `monitor`. A hook that looked for `shell` to find such a script has to look for `monitor` on this version.